The default limit on MCP text in Claude Code changed in version 2.1.296 (October 9, 2026), going from 2,048 to 4,096 characters. It covers MCP tool descriptions that are sent up front and MCP server instructions. An exception followed in version 2.1.299 (October 14, 2026): descriptions and instructions from Anthropic's first-party MCP servers at `api.anthropic.com` began reaching Claude in full instead of being cut at 4,096 characters.